Qonto defined model performance by the actual jobs of its AI agents. A model had to pull accurate answers out of a customer's transaction data, call Qonto's systems to prepare a transfer or draft an invoice, and respond fast enough for an in-app conversation. Anthropic's case study on Qonto, whose complex agent missions ran on Claude Opus 4.5 and Sonnet, adds that Claude stood out for how well it integrates with Amazon Bedrock, from structured outputs and prompt caching to quota management.